**Q: I've run a few campaigns, and my working assumption is that interface confidence helps choose what to test but says nothing reliable about how tightly a binder will bind. Does the binder-gauntlet skill agree?**

It does. The limits language of the binder-gauntlet skill, part of the anthropics/life-sciences repository, says that confidence filters "raise lab hit rates but do not predict affinity". Filtering designed binders on a structure predictor's confidence scores improves the share that work in the lab, according to the skill, yet a higher score should not be read as tighter binding. The skill is similarly restrained about developability descriptors, such as charge, hydrophobic surface and chemical liabilities. These are shown against references in the dossier and are not reported as pass/fail verdicts.